**I'm filtering the Managed Agents stream for `agent.tool_use` to catch advisor calls and finding none. Is logging broken?**

Your logging is probably fine, because consultations don't produce that event. In Claude Managed Agents (beta), when the primary thread consults its advisor model, no `agent.tool_use` events are emitted. The session's event stream shows no `agent.thread_message_sent` either: the platform assembles the consultation input, so the agent has nothing to send.

On the session stream, look for thread lifecycle events with `agent_name` set to `anthropic.advisor`, plus the `agent.thread_message_received` event carrying the advice. There is one place where `agent.thread_message_sent` does show up. List the advisor thread's own events and the advice appears there under that type. Amazon Bedrock doesn't support advisor models.